**What `local_tunnel_client` does to config validation**

`local_tunnel_client` is a top-level key in `config/mcp-proxy.yaml`, the file that configures the proxy (`mcp-proxy`) of a Claude Enterprise MCP tunnel on Docker Compose. With the value `true`, the proxy refuses unknown keys in that file. The reference config turns it on:

```yaml
# The proxy then refuses unknown keys in this file.
local_tunnel_client: true
```